**Pointing the Claude Office add-ins at a Microsoft Foundry resource**

A resource name and an API key are what an admin provides to produce a Claude for M365 manifest for Microsoft Foundry (formerly Azure AI Foundry), and nothing gets created in the cloud account along the way. They are captured as `azure_resource_name` and `azure_api_key` on the Foundry direct path of the `/claude-for-msft-365-install:setup` wizard. Organizations that prefer keyless Microsoft Entra ID sign-in have an extra step afterward: the manifest that the wizard produced needs additional parameters added to it.